An admin at a catering business fixed a typo in the explanation attached to an accepted risk on Claude's Security posture page. Minutes later the team's event log showed a new entry with no text in it and no visible difference, and the developer assumed the import had dropped a field.

Nothing was dropped. The Activity Feed of Claude's Compliance API does not record comments saved with an attestation, nor any mark that a comment exists. Changing a comment takes a new save, which the feed records like any other save with the same value: an `org_security_control_attestation_updated` activity with `action` `renewed`. On or before October 23, 2026 (UTC), a `changed` activity can also record such a save.

The feed leaves out one more attribute that the log cannot fill from these events: whether the control is automatic, manual, or information-only.